**System prompt is cached, newer turns aren't**

*I placed `cache_control` on `system` and on the final message block when creating a Claude message thread, then nothing afterwards. Why don't later turns get written to the cache?*

Position decides how long a breakpoint helps. In the message threads beta (`message-threads-2026-08-12`), create-request breakpoints on `tools`, on `system`, or on a message block before the last one keep working on every later turn. That covers your system prompt.

A breakpoint on the last block of `messages` writes the cache on the request that carries it. Caching each new turn therefore takes a breakpoint on every request. Your unmarked continue requests might still read part of the conversation from the cache, which can make the gap easy to miss.